**Hyphenated `content_scan.reason` values in Plugins API responses**

A security job that matches plugin scan reasons against strings such as `guardrail_tampering` may instead receive `guardrail-tampering` from the Claude Enterprise Plugins API. The hyphenated form names the same concern. It affects the reasons given for `warn` and `fail` scan assessments in `content_scan.reason`, where each underscore becomes a hyphen. Responses use that spelling when the request sends the `ce-plugins-2026-09-01` beta.